**Following an organization data export in the Compliance API**

To learn when an organization data export began, when it finished and whether anyone retrieved the file, query the Compliance API activity feed. Beginning an export produces `org_data_export_started`, finishing it produces `org_data_export_completed`, and accessing or downloading the resulting file produces `org_data_export_accessed`. The `activity_types[]` query parameter narrows the feed by type, and it cannot be combined with `exclude_activity_types[]`.

```
GET /v1/compliance/activities?activity_types[]=org_data_export_started&activity_types[]=org_data_export_completed&activity_types[]=org_data_export_accessed
```